A session that ends after about 4 requests gives cached input little time to pay off. That was the median length in Anthropic's October 2026 Claude Managed Agents run on Claude Haiku 5.5, where the bulk of input arrived as tool results at request two or three and was read from cache once or twice. Five simultaneous attempts per task shared cache entries, lifting the recorded ratio of uncached to cached cost to 1.9. Priced one session at a time, the prompt caching factor was 1.7.